The `mount_path` given to a `type: "file"` session resource in Claude Managed Agents (beta) looks like a filesystem-root path, but it is resolved beneath `/mnt/session/uploads/`. The TypeScript resource entry below places the uploaded file at `/mnt/session/uploads/data.csv`, and not at `/data.csv`. Any prompt that directs the agent to this file should spell out the complete `/mnt/session/uploads/...` location.

```ts
{ type: "file", file_id: file.id, mount_path: "/data.csv" }
```